Up to 16 key-value pairs can be kept on an agent memory store for your own purposes, such as noting which end user it belongs to. Each key must be 1 to 64 characters and each value no longer than 512 characters. These pairs can't be used to filter lists. In the `anthropic_beta_memory_store` data source of the Anthropic Terraform provider, they appear as `metadata`, a map of strings.